A growth lead is taking a US-only scheduling app to the UK and the EU. The features are unchanged, and he asks whether selling in new countries alone calls for a legal look.

Under the Eight-Category Launch Review Framework in Anthropic's `product-legal` plugin (anthropics/claude-for-legal), it does. The regulatory / sector-specific category is auto-skipped only when the users, sectors and jurisdictions are the same as for the existing product.

The key question is "Does this touch a regulated sector, audience, or jurisdiction?" Example sectors are health, financial services, children and students, insurance, telecommunications, employment and advertising. Jurisdictions include US federal, US state, EU, UK and other regions the product reaches. Accessibility and export-control regimes are considered where relevant.

The framework tells Claude to research the applicable regimes, cite the controlling primary sources and verify that they are current, because regulated sectors and jurisdictions change frequently.